**Q: I'm reviewing a colleague's Zoom Virtual Agent web code and want a checklist of callable methods. What does the Zoom plugin for Claude give as the full list?**

The Zoom plugin's virtual-agent skill lists eight methods for Zoom Virtual Agent on the web:

```
close()
endChat()
hide()
show()
ChangeCampaign(id, channel?)
updateUserContext()
waitForInit()
waitForReady()
```

`ChangeCampaign(id, channel?)` is the only one shown with parameters. Two are waiting methods, `waitForInit()` and `waitForReady()`, and the skill's lifecycle names `waitForReady()` as a way to wait for readiness. One detail matters for a checklist: `open` appears among the lifecycle's control calls and among the events, but the eight-item method list does not include it.